**Test expects history to match the live stream, and it fails**

*My integration test records every event from a Claude Managed Agents stream, then compares the list with the session's history. With previews enabled, the history is always shorter. Bug?*

That difference is expected. The beta preview events `event_start` (announces an upcoming event) and `event_delta` (carries incremental text) are never persisted. They exist only on the open stream. `GET /v1/sessions/{session_id}/events` doesn't return them, and no session thread's event history does either.

Filter both types out of the recording before comparing. In Python, where `recorded` is your list of streamed events:

```python
comparable = [
    e for e in recorded if e.type not in ("event_start", "event_delta")
]
```

The buffered `agent.message` is the authoritative record of the reply.